**Strict tool use and structured outputs alongside thinking**

Strict tool use and structured outputs are the Claude API features for guaranteeing the shape of a tool's input or of the answer. They matter to developers who want Claude to think before a tool call, because forcing the call gets in the way: `tool_choice` values `any` and `tool` yield no thinking block under adaptive thinking and a 400 error under the deprecated extended thinking. To leave room for reasoning, set `tool_choice` to `auto` and state in the prompt when the tool should be called.